A French-language real-estate product translates every string in its codebase, and the localization script has picked up the message that its browsing agent sends Claude for actions it didn't perform. The developer wonders whether that string may be reworded.

It may not. The agent uses the browser toolset, a beta class in the Anthropic Python and TypeScript SDKs, in a hand-written loop. Claude's browser use tool requires stopping at the first failed call of a turn, and the `tool_result` for each skipped call has three required parts:

- `is_error`, set to true
- the `toolset_name` of the call being answered
- the exact text `Not executed: an earlier action in this turn failed.`

The string belongs in a constant such as `NOT_EXECUTED`, outside the translation files. The SDK's tool runner, which can run the loop in place of custom code, sends this same answer.